Using AI only where it is needed is the principle behind how MVB Bank divides automated work. Routine steps go to established tools, including robotic process automation, abbreviated RPA. Steps that require judgment, with working out the meaning of a document as the example in Anthropic's case study, are the only ones that MVB assigns to Claude.